Elena, a data engineer, has the same add-on mentioned in three places: her personal settings, the settings her team committed to the repository, and a setting she made for herself in that repository. The three disagree, and she can't tell which one Claude Code obeys.

Claude Code plugins can be set at three scopes, and a fixed order decides conflicts. The local setting overrides the project setting, and the project setting overrides the user setting. In terms of files:

1. Local scope, `.claude/settings.local.json` (you, this repository only), wins over both of the others.
2. Project scope, `.claude/settings.json` (everyone in the repository), wins over user scope.
3. User scope, `~/.claude/settings.json` (you, every project on the machine), gives way to both.

In Elena's repository, her local setting is the one that applies. Without it, the team's project setting would beat her user setting.